Pub trivia hosts use an app in which Claude Opus 5 rules on disputed answers and records the ruling through a required function call. The system prompt says to justify the ruling in a sentence first, yet the sentence never shows up, however the instruction is reworded.

This is how forced tool use behaves on the Claude API. When the `tool_choice` type is `tool` or `any`, the response starts with the `tool_use` block, which holds the call. Claude Opus 5 writes no explanation ahead of it, even on request. It also skips thinking, so the response contains no `thinking` block to display in its place. Anthropic's testing suggests that the missing explanation doesn't reduce performance.

If hosts need the sentence, `tool_choice` set to `auto` lets Claude explain before calling. The call is then no longer guaranteed, so the app must check for a `tool_use` block.